The Docker Compose restart for a self-hosted Claude Managed Agents server recreates the `cma-server` service, followed by a status check:

```bash
docker compose up -d --force-recreate cma-server
docker compose ps cma-server
```

The status should read `healthy`; when it doesn't, inspect `docker compose logs migrate cma-server`. Run these from a terminal that has no `ANTHROPIC_`, `CMA_`, `SSL_CERT_` or proxy variables set, and reuse the `COMPOSE_FILE` value or `-f` options that the stack was started with.